Two Claude API workloads can show the same poor p99 latency, the time taken by their slowest tasks, for unrelated reasons. One may have an agent that keeps looping while the other has calls that stall. A remedy for the first may do nothing for the second. For this reason a developer finds out what makes the slow tasks slow before picking a limit, a retry or a hedge.